An indie developer drafts quest dialogue for a mobile game in a writing tool bought from another company, which runs on `claude-mythos-5-1`. One afternoon the tool's chat shows a Claude API 400 error that says a `thinking` block "is bound to a different conversation", and pressing send again produces the same message.

The cause lies in the tool. Preserved thinking ties each thinking block to the content before it, and the check fails when that content changes or a thinking block between others is left out or moved. Resending can't work, because the history still holds the change.

The fixes, sending `"drop_block"` with the beta header `anthropic-beta: thinking-binding-controls-2026-08-01` or making the integration append-only, are made in the app's requests and code. Someone who doesn't own the app should start a new conversation and tell the app's maintainer about the error.